**Exercise: will this remote session request succeed?**

Each case is a first-page call to `GET /v1/compliance/apps/sessions/remote` in the Compliance API, made on December 10, 2026 with a Compliance Access Key that can read three Claude Enterprise organizations. Decide the outcome, then check the answers.

1. `project_ids[]=chan_01Hq7ZkXw3Tn5vB8mRc2LdPy` and nothing else.
2. The same project, its `organization_uuid` as the sole `organization_ids[]` value, and one `user_ids[]` value.
3. One organization and twelve `project_ids[]` values.
4. `updated_at.gte=2026-12-03T08:00:00Z` with no `order_by`.
5. `order_by=updated_at`, `updated_at.gte=2026-12-03T08:00:00Z`, and `created_at.gte=2026-06-01T00:00:00Z`.
6. `order_by=updated_at` with `updated_at.gt=2026-10-01T00:00:00Z`.
7. One organization and one valid project. Does the result hold every session that the project's sessions started for users?

**Answers**

1. 400. A project filter must cover exactly one organization, and this key reads three.
2. 400. `project_ids[]` and `user_ids[]` cannot be combined.
3. 400. The filter takes 1–10 IDs. They must also be projects in the new projects experience (`is_coordinated` is `true` in List projects) holding up to 5,000 sessions in total.
4. 400. `updated_at.*` filters need `order_by=updated_at`.
5. 400. In that order, `organization_ids[]` is the only other filter allowed. Valid requests in this order also have their own rate limit.
6. Not allowed. On the first page, the bound has to fall within the last 30 days. After a gap this long, list all sessions once in the default order, then return to polling.
7. No. Except for threads on a user's machine, the filter does not return sessions that a project's session starts for a user, and `chats_count` does not count them.